Three printed lines beginning with `ok` are the sign that a machine is ready for the Building blocks code-along from Anthropic's Code with Claude workshops. Getting there takes Python 3.10 or newer, a clone of `https://github.com/anthropics/cwc-workshops`, a move into `cwc-workshops/building-blocks`, an activated venv, `pip install -r requirements.txt` and an exported `ANTHROPIC_API_KEY`. The script that does the verifying, and that explains the remedy if it finds a problem, is `check.py`:

```bash
python check.py
```